**How to record provenance for Compliance API exports**

Chain of custody means being able to show where each archived record came from and that it matches what was exported. For data pulled from the Claude Compliance API, this evidence is built by the exporting client.

1. **Note the request.** This Activity Feed call supplies a source endpoint and two query parameters to record:

```bash
curl --fail-with-body -sS -G \
  "https://api.anthropic.com/v1/compliance/activities" \
  -H "x-api-key: $ANTHROPIC_COMPLIANCE_ACCESS_KEY" \
  -H "anthropic-version: 2026-10-21" \
  --data-urlencode "limit=5000" \
  --data-urlencode "before_id=activity_01DeFgHjKmNpQrStUvWxYzAb"
```

2. **Attach four items to the stored records.** Keep the source endpoint, the query parameters, the run timestamp, and a content hash of each record.

3. **Close the run with a log entry.** List responses contain no `total_count` and no checksum to compare against. Attest completeness by logging the starting cursor, the terminal `last_id`, the number of exported records, the run timestamp, and the final page's `request-id`.

4. **Label file content accurately.** Some Word, PowerPoint, and PDF chat attachments are stored by claude.ai as extracted text. For these, the file content endpoint returns that text and the original file is not included, so a hash of the response describes the extracted text and not the uploaded document.

5. **Export while the content still exists.** After your organization's retention policy removes content, or after a hard delete through the Compliance API, the API cannot return it. A later request cannot reproduce the record, which leaves your archived copy and its provenance metadata as what you hold.